**Reading a refusal's fields after upgrading to Anthropic Python SDK 2.25.0**

Code that reads refusal fields from a beta response needs a type check first, starting with the Anthropic Python SDK release of 2026-12-22, version 2.25.0. The reason is that the object holding those fields stopped having a single type in the beta types. It turned into a union, and its types gained an entry named `schema_enforcement_failed`. The field affected is `stop_details`, and its type should be inspected before any refusal-specific access.